A Compliance Access Key (`sk-ant-api01-...`) whose only scope is the retired `read:compliance_org_settings` fails on each call to the Claude Compliance API's organization settings endpoint, `GET /v1/compliance/organizations/{organization_id}/settings`. The response is a 403 of type `permission_error`. Scopes are immutable once the key exists, so the repair has three steps:

1. Create a new key with `read:compliance_org_data` selected.
2. Update the integration to use it.
3. Delete the old key.

A key that already holds `read:compliance_org_data` is unaffected by the retirement.